**Past the small demo: embeddings with a vector database**

A developer who has run a NumPy similarity search over a few Voyage AI embeddings may next want detailed guidance on retrieval-augmented generation (RAG), including how vector databases fit in. Claude Platform's embeddings quickstart is deliberately brief and refers readers elsewhere for that material. The destination is the RAG recipe in the Claude Platform cookbook, whose address is https://platform.claude.com/cookbook/third-party-pinecone-rag-using-pinecone.